Thinking summaries disappeared from interactive Claude Code sessions by default on April 1, 2026, because version 2.1.89 no longer generated them unless asked. A user who misses the summaries can bring them back with one entry in settings.json, namely `showThinkingSummaries: true`.